**List Events in the Claude Managed Agents beta API**

List Events is the endpoint that returns the events of one Managed Agents session. It is called as `GET /v1/sessions/{session_id}/events`, where `session_id` is a string path parameter naming the session. Events are records such as `user.message`, `agent.message` and `agent.tool_use`. On the Claude API, with the ID in a shell variable, the full URL is:

```
https://api.anthropic.com/v1/sessions/$SESSION_ID/events
```

Results are sorted by each event's `processed_at` value, in chronological order (`asc`) by default.